A museum's developer has a collections-catalog MCP server behind an MCP tunnel in Claude Enterprise. The identity provider runs at `https://sso.example.corp:8443`, and he wants to know what address Claude would use to reach it.

The answer is a tunnel route to that authorization server. The route's name plus the tunnel domain, shown on the tunnel's page in claude.ai, forms a tunnel hostname. A route named `auth` gives a URL such as `https://auth.abc123.tunnel.anthropic.com`. The URL has no port, so `8443` doesn't appear in it, and the route needs no connector.

He can add the route before settling on how Claude finds the OAuth endpoints, because both methods need it. Those methods are Tunnel OAuth configuration, where a connector setting holds the URLs, and split metadata, where the metadata documents list them. Once the route is in place, he completes only the one method he chose.